To expose more information about an error in the Anthropic SDK for Rust, a contributor adds a method or adds a field to the error's variant. Splitting a kind or variant that already exists is not allowed. The repository's CLAUDE.md pairs this with a warning: when an error code, variant or value is given a name, it no longer falls into the arm that used to match it, and this happens silently. No information may depend on that arm alone, whether it is `Unknown` or `Other`.